While proofreading a deck late at night, an editor on a bank's presentation team keeps meeting words like "basically", "really" and "kind of". He looks for a more formal synonym for each.

The IB Terminology Reference supplies none for these words. This investment banking (IB) wording guide sits in the ib-check-deck skill of the pitch-agent plugin in Anthropic's anthropics/financial-services repository, and for hedges and fillers it gives an instruction in place of a substitute. "Kind of" and "sort of" are to be removed or made specific. "Really" and "very" are to be removed or quantified. "Pretty much" is to be removed or made precise, and "basically" is to be removed or clarified. The editor's choice in each case is between deleting the word and sharpening the statement it was attached to.